Reporting an event with no reply needed

Sometimes a Model Context Protocol (MCP) client or server only needs to say that something happened, for example that a resource was modified or that the available tools changed. No result has to come back, so the message travels in one direction and the exchange is complete. Messages of this kind make up one of MCP's two main categories and are called notification messages.